**Q: I noticed a Jus Mundi entry in the Claude marketplace. What is it, and what does "Light Mode" mean?**

The entry is called Jus AI by Jus Mundi (Light Mode), and it appears in the Claude marketplace on claude.com with the tagline "AI-powered global arbitration intelligence". An "Add to Claude" button on the listing lets a user add it to Claude. The "Light Mode" part of the name refers to Jus Mundi's Light AI mode, which is what the listing gives access to. Jus Mundi describes that mode as built for speed. The subject matter is legal research in international arbitration, the field that Jus Mundi's platform covers.